**Sharing house coding rules without a pop-up**

An engineering manager has been pasting the team's style guidance into chat and asking each developer to copy it by hand. She would rather distribute it once, but worries that doing so will make everyone click through a warning.

Claude Code server-managed settings, offered on Claude for Teams and Claude for Enterprise, can deliver a managed CLAUDE.md through the `claudeMd` key. This value doesn't require security approval, because it is instruction text for Claude rather than a command that Claude Code runs.

Two points qualify that. Claude Code still checks permissions for the tools Claude uses while following the instructions, so the text does not bypass those checks. And before Claude Code v2.1.260, a `claudeMd` value did require approval, so developers on older versions may still be asked.